**What is the Postman connector in the Claude marketplace supposed to be for?**

The Postman connector's listing in the Claude marketplace sums up its purpose in one line: "Give API context to your coding agents." The idea, in the listing's own framing, is that coding agents get context about your APIs by way of Postman. If you want to use it, the listing page carries an "Add to Claude" button, which opens in a new tab, so the Postman connector is added to Claude directly from that marketplace page.